`pushMessages()`, the method for supplying hand-built messages to the beta tool runner in the Claude API's PHP SDK, should be called only on turns that produced tool results. On a turn with no tool call, the state stays untouched so that the loop exits. A check on `$toolResults`, the array of `tool_result` entries gathered for the current `$message`, enforces this:

```php
if ($toolResults !== []) {
    $runner->pushMessages(
        ['role' => 'assistant', 'content' => $message->content],
        ['role' => 'user', 'content' => $toolResults],
    );
}
```